**The same address listed twice in a TRES contacts file**

If one blockchain address turns up on several rows of a CSV or XLSX, only one row is imported into the TRES Finance address book: the final one, because a later entry is probably the user's correction. Differences in letter case do not make two addresses distinct for this check, and the user receives a warning about the repeats. The rule is set by tres-import-contacts, a Claude Code skill in the TRES Finance plugin.